A runtime exception about Jackson, the JSON library used by the Anthropic Java SDK, occurs when the SDK detects an incompatible version. One example cause is a Gradle or Maven configuration that overrides the default version. Developers who are sure that their version is in fact compatible can turn the check off, accepting that there is then no guarantee the SDK works correctly. On both `AnthropicOkHttpClientAsync` and `AnthropicOkHttpClient`, this is done with `checkJacksonVersionCompatibility`.